**Typography, tables and color in competitive-analysis**

The `competitive-analysis` skill in anthropics/financial-services has type sizes set explicitly and not left to defaults:

- Slide titles: 28-32pt bold
- Section headers: 18-20pt bold
- Body text: 14-16pt, never below 14pt
- Table text: 14pt
- Sources and footnotes: 14pt, gray

An element type keeps the same size throughout the deck. Tables get a bold, light gray header row, with numbers aligned right and text aligned left. Color is capped at 2-3 muted tones (navy, gray and one accent) whose meanings stay consistent.